Priya is the only lawyer at a growing subscription company, and the growth team has just told her, "We want to launch a referral program with cash rewards." She needs to know which rules apply, who must sign off and where the risk lies.

The `/compliance-check` skill is built for that question. It lives in `legal/skills/compliance-check/SKILL.md` in Anthropic's GitHub repository anthropics/knowledge-work-plugins and belongs to the Legal Productivity Plugin for in-house legal teams. The plugin is designed primarily for Cowork, Anthropic's agentic desktop application, and also works in Claude Code. Given a proposed action, product feature, marketing campaign or business initiative, the skill surfaces applicable regulations, required approvals and risk areas.

```
/compliance-check We want to launch a referral program with cash rewards
```

The skill assists with legal workflows but does not provide legal advice, so the result still needs review by a qualified legal professional.